Severity levels in Code Review, Claude's managed review service for GitHub pull requests, rank each finding. There are three, each with its own marker. 🔴 Important is a bug that should be fixed before merging. 🟡 Nit is a minor issue worth fixing. 🟣 Pre-existing is a bug that was already in the codebase before this pull request. Claude assigns one of these levels to every finding.